# Textbook passage: full and partial model coverage for progress updates

Availability of a beta feature depends on the pairing of model and platform, and progress updates illustrate this well. A progress update is a short note that Claude writes between tool calls for the person watching an agent. In the Messages API, the notes become readable when `thinking.display` is `"updates"` and the request carries the beta `thinking-display-updates-2026-08-18`. Only select models take part.

The complete set has nine members in four families:

| Family | Versions |
| --- | --- |
| Claude Fable | 5.2, 5.1, 5 |
| Claude Mythos | 5.2, 5.1 |
| Claude Opus | 5.6, 5.5 |
| Claude Sonnet | 5.6, 5.5 |

All nine are supported in beta on the Claude API, on Claude Models on Google Cloud in its Anthropic managed and Google managed forms, on Microsoft Foundry (hosted on Anthropic), and on Amazon Bedrock (bedrock-runtime).

The remaining platforms offer subsets. Claude Platform on AWS drops the Mythos row and keeps everything else, which leaves seven models: Claude Fable 5.2, Fable 5.1, Fable 5, Opus 5.6, Opus 5.5, Sonnet 5.6 and Sonnet 5.5. Amazon Bedrock lists five. Microsoft Foundry (hosted on Azure) is the smallest, with three: Claude Opus 5.5, Claude Sonnet 5.6 and Claude Sonnet 5.5.

Consider an agent that runs on Claude Mythos 5.2 through the Claude API. It could move to Microsoft Foundry (hosted on Anthropic) and remain on a supported pairing, but neither Claude Platform on AWS nor Microsoft Foundry (hosted on Azure) lists that model for the feature. A team that needs one model supported across every platform has two candidates, Claude Opus 5.5 and Claude Sonnet 5.5.